**Recovering when an MCP server rejects the version**

An assistant app that Amara built for a newsroom shows "something went wrong" whenever it reaches a server that speaks a different protocol edition. Reporters give up, and Amara has been hard-coding a version for each server by trial and error.

Model Context Protocol (MCP) version `2026-07-28` gives her client what it needs to recover. Each request declares its version in `_meta`. If the server does not support that version, it responds with an `UnsupportedProtocolVersionError`, which lists the versions the server does support.

Amara's client should compare that list with the versions it implements. If one appears in both, the client can retry the request, declaring that version in the `io.modelcontextprotocol/protocolVersion` key. If no mutually supported version exists, the client can surface an error to the user.